**Q: How do I retrieve a Claude model's details through Google Cloud with the Anthropic managed setup? Where do the project and workspace go?**

Both go in the URL path. On Google Cloud (Anthropic managed), a Get a Model request targets `claude.googleapis.com`, names the project and the workspace as path segments, and ends with `/invoke/v1/models/$MODEL_ID`. Authentication uses an access token printed by gcloud and sent as a bearer token:

```bash
curl https://claude.googleapis.com/v1/projects/$ANTHROPIC_GOOGLE_CLOUD_PROJECT/locations/global/workspaces/$ANTHROPIC_GOOGLE_CLOUD_WORKSPACE_ID/invoke/v1/models/$MODEL_ID \
    -H 'anthropic-version: 2026-10-21' \
    -H "Authorization: Bearer $(gcloud auth application-default print-access-token)"
```

The location segment in this request is `global`. Set `MODEL_ID` to either a model identifier or an alias.